**Unify plugin for Claude: which tools handle objects and attributes?**

The Claude marketplace listing for Unify shows nine such tools, at three levels:

- Objects: `create_object`, `get_object`, `delete_object`
- Object attributes: `create_object_attribute`, `get_object_attribute`, `delete_object_attribute`
- Attribute options: `create_object_attribute_option`, `get_object_attribute_option`, `delete_object_attribute_option`

Each level has the same three verbs, namely create, get and delete. The names also build on each other: the attribute tools add `_attribute` to the object tool names, and the option tools add `_option` to the attribute tool names. Tools for individual object records, such as `get_object_record`, carry `object_record` in their names instead.